To call the Claude API endpoints that manage federation issuers, federation rules and the workspaces on those rules, a caller first needs the right credential, and there are two routes to it. A workload identity federation rule, WIF rule for short, can supply it, and so can running `ant auth login --scope org:admin`. Either route yields what the Federation endpoints require in place of an Admin API key: an OAuth access token with the `org:admin` scope.